**The Claude Academy connector and its four tools**

Claude Academy, at academy.claude.com, is Anthropic's free learning site for Claude. The Claude Academy connector brings that material into a conversation: Claude can search Academy's courses, tutorials, and use cases and read them for you, and every answer links back to the site. The connector is read-only and requires no account or sign-in.

Technically it is a Model Context Protocol (MCP) server at https://academy.claude.com/mcp, and it offers four read-only tools.

**search_academy** runs a keyword search across courses, lessons, tutorials, and use cases. The search can be narrowed to one kind of content or one product. Results come back ranked, with links, and indicate which pages include video.

**get_content** reads a single item identified by its Academy path or URL. Lessons, tutorials, and use cases arrive in full. A course arrives as its summary, objectives, and ordered lesson list. Quizzes and members-only lessons are the exception: only the summary, objectives, and outline are returned, so you open those on the site.

**list_content** enumerates everything published on Academy, optionally filtered by kind or product. Each course shows its lesson count, and items with video say how many. Lessons appear only when `kind=lesson` is requested or through their course.

**show_content** displays one course, lesson, tutorial, or use case. Apps that support it render an interactive card in the conversation, images included; other apps receive the item's text and link, as with `get_content`. Claude usually shows the card when you ask for the item itself, as in "Show me that lesson," and it may ask your permission first.